**Killing the shell is only part of the job**

When Claude asks an application to replace its shell, terminating the old process leaves two steps undone. A new bash process must be launched so later commands have somewhere to run, and Claude must receive a `tool_result` saying the restart happened. The request that triggers all three steps arrives as the input `{"restart": true}` in a `tool_use` block for the bash tool, the Claude API client tool whose current version is `bash_20250124`.